A lawyer must have a basis in law and fact: that is how MR 3.1 is described in Anthropic's guidance for drafting briefs with Claude. By that guidance's reasoning, an unflagged weak argument raises a candor problem under the rule and also costs the lawyer credibility in front of the tribunal. A draft is meant to leave the lawyer better informed, not falsely sure of a poor position. This reasoning appears in the brief-section-drafter skill in Anthropic's claude-for-legal repository.